**What happens with name clashes if I point Claude Desktop's storage folder at a folder that already has files in it?**

Changing the storage folder in Settings makes Claude Desktop copy your Cowork files to the folder you choose. If that folder already contains a different file with the same name, Claude Desktop moves the existing file into a subfolder whose name starts with `Replaced files`. Look through that subfolder for edits you want to keep before deleting it. Your app version matters here: versions of Claude Desktop released before December 17, 2026 may overwrite the existing file instead of moving it aside. With one of those versions, pick an empty folder as the new storage folder.